A product designed around a particular output length or style might need its prompts tuned for Claude Opus 4.8. The reason is that reply size varies with the request: open-ended analysis tends to come back much longer, and simple lookups tend to come back shorter. This is response length calibration, in which Claude Opus 4.8 sizes each answer to its own estimate of task complexity instead of applying one default verbosity.